**Questions and answers on the Claude Code Migration Kit's files**

*What does `prompts/03-stress-test.md` do?*
It runs Step 2 of the Claude Code Migration Kit (repository anthropics/code-migration-kit-with-claude-code). The rulebook of translation decisions has not yet met real code, so two exercises, a bakeoff and a pilot, test it before parallel translation begins. Proposed amendments wait in a queue for the human and are never self-applied.

*When is `templates/settings.json` installed, and by whom?*
The human copies it to the target repo's `.claude/settings.json` ahead of prompt 03. It contains the denies, which ban expensive operations by configuration instead of by request, and Step 2's pilot needs them live. They stay on through Step 4 (prompt 05), and the test denies are switched on again for the fix loops of Step 6. See `templates/settings.README.md`.

*How does Step 3 know what is left to translate?*
`scripts/queue_runner.mjs` treats any manifest entry without an output file on disk as queued. The manifest is `migration/manifest.tsv`, produced in Step 1 when prompt 01's closing action runs `scripts/make_manifest.py` on the dependency map's order.

*What is `prompts/06-post-parity.md` for?*
It runs once the Step 6 done-gate is passed and clears the deferred `BUG(port)`, `TODO(port)` and `PERF(port)` markers. Each fix is a separate flagged change, confirmed by re-running parity.

*Does the rulebook keep its form in a redesign?*
No. In a structure-preserving migration it is a lookup table for how each construct translates, while in a redesign it becomes a design document stating what the new architecture is. Work is then divided by module or subsystem rather than by file. Behavior matching needs no change, as internals are invisible to it.